Priya keeps the books for a small furniture importer. Her week includes sending invoices to retailers, paying overseas suppliers and checking how much money is coming in against what is going out. Her company uses Airwallex, and she wonders whether Claude has an add-on built for that kind of finance work.

The Claude plugin marketplace lists one called Airwallex. It is made by Airwallex itself and is described as an "Airwallex CLI plugin for Claude", where CLI stands for command-line interface.

According to its listing, the plugin provides skills in six areas: payments, billing, invoicing, beneficiary creation, card provisioning, and cashflow management. Priya's tasks match three of them: invoicing, payments and cashflow management.

To find it, she can open the marketplace page at https://claude.com/marketplace/plugins/airwallex, which offers an "Install in" option and a "View source" link to the plugin's source.